**Q: The model picker in Claude Desktop's Code tab shows only three models up top, and some entries can't be clicked. Were the older ones removed?**

They were moved. Claude Desktop v1.13576.0 (2026-06-16) reorganized the Code model picker so that the three headline models appear at the top level, with older models and context-size variants under "More models". Each model gained a capability description, and models that are currently unavailable began to appear disabled instead of failing when selected.

An entry that you can't click may also be restricted. Claude Desktop v1.14271.0 (2026-06-18) updated the picker to show restricted models as non-selectable, with a badge that explains the restriction. That update also made the picker reflect your organization's allowed default model.